**Two customer requests came in. Does either one justify separate storage?**

Our platform uses Enterprise Frontier Safeguards (EFS). Customer A says the safety data has to live in their cloud account. Customer B says they must be able to revoke their key. I'm unsure whether these are the situations that the customer-owned setup is meant for.

**Answer:** Both requests match it. EFS names two reasons to use a customer's own bucket and key: the customer needs to keep safety data in their own cloud account, or the customer needs to be able to revoke their key. The bucket can be in Amazon S3 or Google Cloud Storage. Weigh one trade-off first: a customer who holds the bucket and sends requests might infer text that you add to those requests, such as your system prompt.